**I believe the Claude API beta lets you redact an individual memory version. Is that correct, and what's the request?**

That's correct. The Claude API beta reference includes an operation named Redact a Memory Version. It is a POST request to the version's path with `/redact` at the end:

```
POST /anthropic/v1/memory_stores/{memory_store_id}/memory_versions/{memory_version_id}/redact
```

Two identifiers go in the path: `memory_store_id` names the memory store, and `memory_version_id` names the version to redact. Without the `/redact` suffix, the same path accepts a GET request, which is Retrieve a Memory Version.